"Suggested Domain Files" is a list that accompanies the Domain Reference File Template in the data-context-extractor skill of Anthropic's Data Analyst plugin. It names common data domains to document and says to create a separate file for each one. There are seven:

- `revenue.md`
- `users.md`
- `product.md`
- `growth.md`
- `sales.md`
- `marketing.md`
- `support.md`